**How often a member's spend resets**

Usage credit spending in a Claude Enterprise organization is capped over a repeating window, and spend resets when the window turns over. At present that window is always `"monthly"`. A client should not break if some other string appears later, since additional windows may be introduced; an unrecognized one is best handled as an opaque value. The field that carries this window is `period`, on spend limits in the Claude Enterprise Admin API (public beta, for Enterprise plans that have usage credits turned on).